**Backing out of a slide's text box with a screen reader**

Kwame, a blind policy analyst, is editing text on a slide in a Claude Slides deck that he opened from a conversation. He wants to back out without closing his work, and he wants to hear when he has arrived.

Escape does this in a Claude artifact, moving outward one step per press. It first closes any open menu, pop-up, or dialog. Next it steps out of whatever he's working in, such as the slide's text box or a comment box. Further presses bring focus, the target of the next key press, to the artifact panel that holds the deck.

At that point his screen reader says "Artifact panel" and the artifact's title, and the panel stays open. One more Escape would close it. Legacy artifacts don't have this Escape route out of their content.